A monitor for plugin marketplaces should not raise an alarm on `null`, which only means that no synchronization has been attempted yet, and which is permanent for marketplaces with the `manual` source. The values that signal a failed latest run are `failed_content`, `failed_transient`, `failed_auth` and `failed_limits`; the other two are `success` and `in_progress`. The Claude Enterprise Plugins API exposes this on each `plugin_marketplace` object as `sync_status`.